Same tool entry, different platform, different outcome: a Claude Fable 5.2 request whose `tools` include type `computer_20251124` avoids the 400 error on Amazon Bedrock and receives it everywhere else. Code often carries that entry over from Claude Fable 5, which takes it together with its beta header. The fix for computer use on Claude Fable 5.2 is to declare the computer use toolset, `computer_toolset_20260801`, in its place.